A skill in a Claude Code plugin is a `SKILL.md` file, and each one gets its own directory under `skills/`. Claude reads the `description` of every skill. When a user's request matches one, Claude loads that skill's instructions and follows them. The user can run it directly too: saved as `skills/review/SKILL.md` in `my-plugin`, this skill runs as `/my-plugin:review`.

```markdown
---
description: Reviews a pull request for style and test coverage. Use when asked to review code.
---

Review the changed files. Report style problems first, then missing tests.
```